**Q: Is the Schwab Advisor Services connector Schwab's own AI model, the thing that writes the recommendations?**

It is not. Schwab's disclosures say that the Advisor Services connector "is not an AI model and does not itself generate advice, recommendations, or responses." Schwab describes it instead as a connection layer. Its job is to let authorized users retrieve authorized Schwab data for transmission to approved third-party tools and AI services. In the version listed in the Claude marketplace, that means connecting Schwab Advisor Center information to Claude, with read-only access. The disclosures add that third-party providers and AI tools are independent from Schwab.